A graduate student named Lena sets up a new Ubuntu workstation for her lab's simulation code. She starts Claude Code, and a warning says the sandbox did not start. She has no idea which part of the system is in the way.

On Linux, Claude Code 2.1.310 made this case easier to diagnose. The sandbox is started by bubblewrap, and Ubuntu's AppArmor restriction on user namespaces can keep bubblewrap from starting it. When that restriction is the cause, both the sandbox startup warning and the `/sandbox` command now name it and say how to lift it.

Lena can read the startup warning, or run this inside Claude Code:

```
/sandbox
```

If the AppArmor restriction is what is stopping bubblewrap, the message identifies it and tells her how to lift it.